On July 7, 2026, Anthropic announced that Claude Cowork, the Claude product in which a user hands Claude a task to carry out across connected tools, was coming to mobile and web. The aim was for a user's sessions and files to go wherever the user goes, on any device. Access was offered as a beta, rolling out over the following several weeks, with Max plan users first and more plans to follow.